An orchestra's touring office uses a tool that asks Claude Opus 4.5 to untangle a whole season of venues, freight and rehearsal days. The developer raised the reasoning allowance to 48,000 tokens, and the calls started timing out. A retry loop wrapped around them only repeats the wait.

The allowance is `budget_tokens` in extended thinking, the legacy setting turned on with `thinking.type: "enabled"`. A bigger budget brings more latency, and for budgets over 32,000 tokens the right route is batch processing, which avoids the timeouts. The season-planning job should be submitted that way, with `max_tokens` still higher than 48,000.

It is also worth checking `usage.output_tokens_details.thinking_tokens` to see how much Claude Opus 4.5 really used, since larger budgets have diminishing returns. Extended thinking is deprecated, and Claude 4.7 and later models reject it with a 400 error.